**The lambda passed to `withOptions()`**

`withOptions()` accepts a lambda whose parameter is an options builder, and the setters called inside it define a modified configuration. In the Anthropic Java SDK the method exists on any client and on any service. The modifications belong to the returned object, so capture it in a variable; the original is not affected.

```java
AnthropicClient clientWithOptions = client.withOptions(optionsBuilder -> {
    optionsBuilder.baseUrl("https://example.com");
    optionsBuilder.maxRetries(42);
});
```